A data analyst named Theo is writing setup notes for interns who will call the model claude-opus-4-7 from their terminals. He tested his commands on a recent install, but some lab laptops were imaged in the second week of April 2026. He needs to state the oldest tool version that his notes cover.

For the `ant` CLI, Anthropic's command-line tool, that version is 1.2.0. Released on 2026-04-16, it added API support for three things: the claude-opus-4-7 model, token budgets and `user_profiles`. Versions 1.0.0 (2026-04-08) and 1.1.0 (2026-04-09) predate that support. Theo should write "`ant` CLI 1.2.0 or later" at the top of his notes and have the interns update any laptop that still carries an earlier build. The same release introduced the support for token budgets and user profiles, should the notes grow to cover them.